**Why did `block.Type.GetString()` break in the Anthropic C# SDK v13?**

*I check content block types by string, and that code dates from v12.*

`ContentBlock` is a union class, meaning it holds one of several variants. In v12 its `Type` property was a `JsonElement`. Version 13 makes it an `ApiEnum<string, T>`, where `T` is a new enum with a member per variant, here `ContentBlockType`. Other unions changed likewise, including `RawMessageStreamEvent.Type`.

```csharp
// Before
if (block.Type.GetString() == "tool_use") { }

// After
if (block.Type.Value() == ContentBlockType.ToolUse) { }
```

When you need the text itself, call `block.Type.Raw()`. It gives you the string even when your installed SDK version has no matching enum member.